**What `vault_ids=[vault.id]` does and doesn't grant**

`vault_ids` supplies credentials to a Claude Managed Agents (beta) session, but access to an MCP server depends on an agent declaring it. Take a lead agent that delegates to a researcher subagent, where the GitHub MCP server appears only in the researcher's definition, and a session created in Python with the vault holding the GitHub credential:

```python
session = client.beta.sessions.create(
    agent=lead_agent.id,
    environment_id=environment.id,
    vault_ids=[vault.id],
)
```

The researcher's thread, its own event stream in the session, receives the credential. The lead has no access to the GitHub server.